**Two agents, one change to the workspace default**

Picture two Claude Managed Agents sessions running while the workspace's default inference geography is changed. The first session's agent has no pin, so its later model requests follow the new default, because the default is read when each request is served. The second session's agent is pinned, so its geography stays the same for the session's whole lifetime. What separates them is one key in the second agent's `model` object, `inference_geo`:

```json
{"id": "claude-opus-5-6", "inference_geo": "us"}
```